Suppose a secrets manager or pipeline rotates your keys, and Claude in Slack has to keep reaching a service protected by an API key, a password or a private key. Perhaps you also have to review what credentials are in place, or end Claude's use of one of them. Each of these needs points to Claude Tag Bundle credentials, which you control with the Claude Tag API. That API is in beta and open only to Claude Enterprise organizations.